Angela manages an HVAC service company and has been surprised before by setups that took longer and cost more than anyone mentioned. This time she wants to know what she's agreeing to first.

The build-connector skill in Anthropic's small-business plugin tells Claude to state what discovery found, and what it means in time, before building anything. Its discovery guide asks for cost, effort and blocker in three lines, which it says is enough for the owner to decide. The sample report looks like this:

```
ServiceTrade isn't in the Claude connector directory, but it's on Zapier
with work-order searches that cover what you need.

One thing: at your volume this lands on Zapier's paid tier. Worth knowing
before we build.

Setup is about twenty minutes on your side. Want me to walk you through it?
```

The sample says the tool is on Zapier, warns about the paid tier and estimates the setup time.